**Anthropic's changelog for the week of December 7–11, 2026**

Resuming interrupted work and giving administrators more control were the two themes of Anthropic's changelog roundup dated December 12, 2026. For developers, the news was the ability to continue from where they had stopped in Claude Code. For admins, it was a set of new controls for Claude Code and for Claude Desktop on third-party (3P), where an organization routes Claude through a provider of its choice. The post carried the title "Also shipped this week: December 7–11".